A 17% performance improvement and state-of-the-art results on general-purpose corpora were the two claims attached to one Voyage AI model in the July 2, 2024 Claude Cookbook guide on retrieval augmented generation. That model was voyage-code-2. When a generated answer in the recorded run attributed it to "Anthropic's Voyage AI", the judge, Claude 3.5 Sonnet, flagged the wording as a small error because the reference answer treated Voyage AI as a separate entity.